**What's inside the spreadsheet Claude makes for case interview practice?**

In Claude Academy's case practice example, the Excel model that Claude builds from an uploaded case has five components:

- **Data extraction sheet:** the case's key metrics (revenue, costs, market data, customer segments), organized and labeled.
- **Calculation sheets:** profitability broken down by business line, margin calculations, and growth projections.
- **Framework templates:** pre-built structures for break-even analysis, market sizing, and competitive positioning.
- **Scenario analysis:** assumption cells you can adjust to test different strategies.
- **Dashboard summary:** the key findings and metrics that should drive your recommendation.

That list describes what Claude produced for the example case.